**Q: Did the newer Opus come with a price bump? My manager assumes every new Claude model costs more and that Claude Sonnet 5's cheap rate was temporary.**

Neither assumption held in the summer of 2026. Claude Opus 5 launched on July 24, 2026, at $5 / $25 USD per MTok (million tokens), the same pricing as Claude Opus 4.8. Claude Sonnet 5's $2 / $10 USD per MTok did begin as an introductory price, with an increase to $3 / $15 USD per MTok scheduled for September 1, 2026. On August 10, 2026, Anthropic made $2 / $10 the standard price for Claude Sonnet 5 and stated that the scheduled increase would not occur.